**One app identity for the whole company**

Ravi, a systems engineer, usually integrates tools through a single application identity with no human login. He wants to connect Claude to the company's SharePoint that way so employees can skip signing in.

The Microsoft 365 connector can't be set up like this. It supports user-level access only, and access with service principal authentication is not supported. The connector is an Anthropic-hosted integration that reaches Outlook, SharePoint, OneDrive, and Teams through user-delegated permissions.

Ravi should plan for individual sign-ins. On Team and Enterprise plans, an Owner enables the connector under Organization settings > Connectors > Browse connectors > Add "Microsoft 365." On every plan, a Microsoft Entra Global Administrator completes a one-time consent for the tenant. Each person then authenticates with a work or school account tied to that Microsoft Entra tenant.